# Questions and Answers: Stripe's Connector for Claude

**What does the Stripe connector offer?**
Its entry in the Claude marketplace sums it up as "Payment processing and financial infrastructure tools."

**How is it added to Claude?**
The Stripe listing carries an "Add to Claude" link, which opens in a new tab.

**What supplies the tools, and who uses them?**
They are defined by the Stripe Model Context Protocol server, often shortened to the Stripe MCP server. The listing says that AI agents can use them.

**What can an AI agent do with them?**
The listing names two things. An agent can interact with the Stripe API, and it can search Stripe's knowledge base.

**What is in that knowledge base?**
It includes Stripe's documentation and its support articles.

**Which of the server's tools have the `stripe_api_` prefix?**
Four of them do, and the listing shows them one after another in this order:

- `stripe_api_search`
- `stripe_api_details`
- `stripe_api_read`
- `stripe_api_write`

**Are reading and writing listed as one tool or two?**
They appear as two separate entries, `stripe_api_read` and `stripe_api_write`.

**Is `search_stripe_documentation` part of the `stripe_api_` group?**
It is not. That tool is on the Stripe connector's list, directly before `stripe_api_search`, but its name lacks the prefix. The four prefixed tools make up part of a longer list of 11.